"Who checks the agent's work, if not the agent?" asks the lead of a team whose product writes onboarding handbooks for restaurant chains. Her plan is to open a second session, paste each draft into it, and relay the critique back by hand-written glue code.

With an outcome in Claude Managed Agents (beta), that reviewer already exists. An outcome is a stated goal plus a rubric, sent to a session as a `user.define_outcome` event. A separate grader, with its own independent context window, scores every iteration against the rubric. It then feeds per-criterion gaps back to the agent, which revises.

So if the rubric lists "includes an allergen table" and "has a first-week schedule" as separate criteria, the agent learns which one fell short. The team's job is to write explicit criteria, since vague ones produce noisy loops.